A platform engineer wants an alert whenever relocating a Claude artifact leaves colleagues with more or less access than before. The Compliance API's `claude_artifact_moved` activity, returned by `GET /v1/compliance/activities`, has fields for this. `member_raised_count` is the number of people whose individually shared access level was higher after the move, and `member_lowered_count` is the number whose level was lower. Both measure access given through the folder holding the artifact and the folders that contain that folder.

Her alert logic must handle missing values. These two counts, together with `member_gained_count` and `member_lost_count` (people individually shared on those folders only after or only before the move), are all absent when they could not be determined. An absent count means unknown, so she should not default it to zero.